**Q: Where did my `ignorePatterns` go? They used to be in my Claude Code project config.**

They were moved into permission rules. Claude Code 2.0.35, released on November 6, 2025, migrated `ignorePatterns` out of the project config and turned them into deny permissions in the localSettings. If you are searching the project config for your old patterns, check the deny permissions in your local settings instead. Advice written before that date which tells you to edit `ignorePatterns` in the project config describes the arrangement that existed before the 2.0.35 migration. You can confirm your version with `claude --version`.